**Q: After moving from Claude Opus 4.1 to Claude Opus 5.6, some responses to very long prompts stop early with no error. How do I detect that?**

Look at the response's stop reason, which tells you why generation ended. When a Claude Opus 5.6 response fills the context window, it stops with `model_context_window_exceeded`. Claude Opus 5.6 accepts a request whenever the input fits in the window, so the output can run into the limit partway through.

Add a branch for it. With the Python SDK:

```python
response = client.messages.create(...)

if response.stop_reason == "model_context_window_exceeded":
    # Handle context window limit appropriately
    pass
```

Replace `pass` with whatever your application should do when a response has reached the window limit.